**Cell-cell proximity and lymphocyte diffusivity in Claude**

How diffuse the tumor-infiltrating lymphocytes are on an H&E slide is quantified by the metric `tils_diffusivity`. How the nuclei of two cell types co-occur, on average, within a 20-micrometer radius is captured by `average_co_occurrence_{cell_type}_{cell_type2}_rad_20.0um`, which covers a selection of biologically relevant cell-cell interactions. Both values come from Owkin's Pathology Explorer agent, and Claude obtains them by way of the Owkin connector.